Claude Haiku 5.5 has two Claude API price tiers, chosen by prompt length. For prompts up to 100,000 tokens, the USD rates per million tokens are $0.10 for base input, $0.125 for 5-minute prompt cache writes, $0.20 for 1-hour cache writes, $0.01 for cache hits and $0.50 for output. For prompts over 100,000 tokens, the same five rates become $0.50, $0.625, $1, $0.05 and $2.50. Each rate in the upper tier is five times its lower-tier counterpart.